Flipping **Respect .gitignore in file picker** in Claude Code's `/config` saves your choice to `~/.claude.json`, not to a `settings.json` file. That saved value is a fallback, used when none of the user, project, local, or managed settings files defines the same key. If the toggle seems not to change which ignored files the `@` picker offers, check those files for an entry named `respectGitignore`, the key that the toggle writes.